Starting a new museum-guide project, Yuki writes a Model Context Protocol (MCP) client that speaks only the newer, handshake-free protocol versions. A reviewer suggests an extra opening call on every STDIO connection to test how old the server is, because another team's client does that.

Yuki can decline. In MCP proposal SEP-2575, "Make MCP Stateless" (created 2025-06-18, status Final), the probe with `server/discover` is meant for STDIO clients that support both a new stateless version and a legacy version requiring `initialize`, since they must pick between the two. A client that supports only new-style versions has no need to probe. It uses its preferred version and handles `Unsupported protocol version` errors normally.

Her client therefore needs ordinary handling for that error and no startup version check. The SEP preserves the design as accepted, and the current MCP specification and changelog cover anything changed since.